Fewer advisor choices come with the move from a Claude Opus 5.5 executor to a Claude Fable 5.2 executor. The older executor works with several advisors, among them Claude Fable 5.1 and Claude Opus 5.5 itself. Leaving either in place after the switch yields a 400 error from the advisor tool (beta). Change the advisor together with the executor, setting its `model` to `claude-mythos-5-2` or `claude-fable-5-2`.